An error is the mandatory answer when an MCP (Model Context Protocol) server offers tools in a sampling request to a client that has not declared `ClientCapabilities.sampling.tools`; the client MUST return one. With the capability declared, the server can list `Tool` objects for the model to use while it generates. That list is the optional `tools` array in `CreateMessageRequestParams`, the params of `sampling/createMessage`, through which a server asks the client for LLM output. SEP-2577 deprecates the request from version 2026-07-28.